# Review Notes on a Teammate's Claude Code Prompts

A senior engineer looked over a newer colleague's week of Claude Code prompts and left these comments.

**Opening prompt on an unfamiliar repository: "explain this helper function"**

You went straight to a detail. With a codebase that is new to you, ask Claude Code broad questions first and narrow down afterward. While you are getting oriented, have it describe the coding conventions and patterns the project uses, and request a glossary of project-specific terms.

**Several prompts hunting for where functions are used**

Install a code intelligence plugin for our language. It equips Claude with precise "go to definition" and "find references" navigation, which helps when you are looking for relevant code.

**Bug report: "it's broken"**

Claude needs more to work with. Include the command that reproduces the issue and produces a stack trace, and list any steps that lead to the error. You told me that this failure only shows up some of the time, so say that too: Claude should know whether an error is intermittent or consistent.

**Refactoring request: "modernize everything"**

Break this into small increments that can each be tested. Other modules call this code, so state that the changes must maintain backward compatibility. I would also ask Claude to explain the benefits of the modern approach.

**Test request: "write some tests"**

You asked me whether you need to spell out our test style. Claude Code examines the project's existing test files and matches the style, frameworks and assertion patterns already in use. What your prompt lacks is the behavior you want verified, so be specific about that.